`GET /v1/organizations/ip_allowlist`, a beta endpoint of the Claude Admin API, returns the stored ranges, so you can use it to review the IP allowlist before anyone turns it on. The review matters because a stolen credential can change the list from any address while the allowlist is off, and the changed list applies once it is turned on in settings. With the Python SDK:

```python
import anthropic

client = anthropic.Anthropic()

allowlist = client.beta.organization.ip_allowlist.retrieve()

print(f"ranges: {', '.join(allowlist.ip_ranges)}")
```